**Professions that gain from early preprint access in Claude**

In fast-moving fields, a preprint can be read 3-12 months before formal publication, which helps academic researchers stay current. PhD students and postdocs find recent work for literature reviews, editors and publishers discover preprints to solicit, and grant reviewers and funding officers track funded output. Pharmaceutical and biotech scientists monitor early-stage research, science journalists verify preprint status before reporting, and meta-researchers and bibliometricians analyze preprint-to-publication rates. These are the audiences of Claude's bioRxiv connector.